Two kinds of reader follow an artifact's path after a hill-climbing eval of a Claude app. One is the full report viewer, which loads the file and displays it. The other is a person working from the lite report, who opens the file directly because that report displays no artifacts. The claude-api skill's workflow serves both with one convention: paths start at the flow root, as in `v2/out/case_3.html`. That rule covers the `ref` of each attachment, whether it sits in `results.jsonl` or in a trace.